When a data structure is written inline inside one RPC method definition, no other method can reuse it. In the Model Context Protocol (MCP) specification this produced redundancy and raised both the complexity of protocol updates and the chance of errors in them. Improving maintainability by moving such structures into independent definitions was one of the motives behind the proposal created on 2025-08-08 as SEP-1319, which later became Final.